Primary Owner Data Exports is the Claude for Education capability that lets a university's Primary Owner, the designated manager of its accounts and data, request access to user data. An export may contain a user's conversations with Claude, uploaded files and usage patterns. The capability is disabled by default, so the Primary Owner has to contact Anthropic support to request and enable it.